**Token counts that move between polls of a Claude dream**

Two polls of the same dream in the Claude Dreams API (beta) can return different `usage` numbers. That is expected while the job is actively working: it is reading the memory store and session transcripts it was given and writing the reorganized result, and its token counts update during that time. The result is not yet complete at this stage, since the output memory store holds the full result only at `completed`. The status that marks this active phase is `running`.